Omar inherited an event-planning agent that farms out venue searches and catering quotes to other agents. Its configuration has a list mixing plain strings with small objects, and he needs to understand it before adding a third helper.

He is looking at a `coordinator` setup in Claude Managed Agents (beta), created through `POST /v1/agents` with `anthropic-beta: managed-agents-2026-04-01`. The session's primary thread orchestrates work by spawning session threads, and each thread runs an agent drawn from the `agents` roster of 1–20 entries. An entry can be an agent ID string, a versioned reference, or `{"type": "self"}`, which allows recursive self-invocation.

```json
"multiagent": {
  "type": "coordinator",
  "agents": [
    "VENUE_AGENT_ID",
    {"type": "agent", "id": "CATERING_AGENT_ID", "version": 2},
    {"type": "self"}
  ]
}
```

The capitalized IDs are placeholders. Anthropic recommends the `multiagent_20261001` type instead of `coordinator`.